At a water utility, the engineer who built an internal pump-diagnostics assistant filled in the required storage field, left the second one untouched, and now wonders whether anything readable will ever reach the team.

That second field is **Safety Case and Transcript storage**, an optional setting of a workspace with Enterprise Frontier Safeguards (EFS), in beta on Claude Platform. It sets where Anthropic sends Transcripts and Safety Cases for your team to read. It differs from **Sealed Safety Data storage**, whose encrypted contents your team can't read.

While the setting stays at **Not copied to your storage**, the team gets Safety Cases only if the organization has access to the Safety Cases API. That matters because EFS makes your organization responsible for reviewing them. The setting can be chosen at setup or later: open the Claude Console's Data retention page, switch to the workspace, select the bucket there, and save.